**Questions developers ask before editing a cached Claude prompt**

These answers concern explicit cache breakpoints in the Claude Messages API. A breakpoint is `"cache_control": {"type": "ephemeral"}` placed on a block, and a segment is the content that a breakpoint closes off. The layout assumed here runs in this order: tools, instructions, retrieved documents, conversation.

*My agent has six tools. Does each one need a marker?*
No. One `cache_control` on the last definition in the `tools` array caches all six.

*Our product manuals are refreshed often, but the assistant's rules hardly change. Can they share the system prompt?*
They can, as two separate text blocks in `system`, each with its own `cache_control`. Put the rarely changing rules first and the retrieval-augmented generation (RAG) documents second. The manuals are then cached independently, and replacing them leaves the tools cache and the instructions cache valid.

*What happens if I reword one rule in the instructions?*
A change invalidates the segment it falls in and every segment that follows. The instructions, the manuals and the conversation are all invalidated, while the tool definitions, which come earlier, remain valid.

*And if I fix a typo in a tool description?*
Tools form the first segment, so the same rule reaches everything: the tools and all three later segments are invalidated.

*Is lost cache reuse the only risk of editing earlier content?*
Not on Claude models with preserved thinking. On those models, a request that alters earlier content can be rejected with a 400 error when it sends thinking blocks back. While a conversation on such a model is under way, deliver the change in a new message and leave the earlier content as it was.